**Owner steps and engineer steps, started together**

Owner steps in a Claude Enterprise MCP tunnel compromise response belong to someone with the Owner or Primary Owner role, who begins by archiving the tunnel. The remaining steps belong to the engineer who runs the tunnel stack, who begins by saving the logs and runs the commands in each cluster and host. Both people start together. Once the logs are saved, the engineer goes further only for a tunnel that has been archived, and the check of each tunnel is the exception to that rule.